Following a Claude Managed Agents session from Go is a two-way job: the program reads events, and it also replies whenever a tool call stops for its decision. The reply goes to the session being streamed, using the same `session.ID`, and reading resumes afterward. In the Anthropic Go SDK's beta namespace, the trigger is an event whose `EvaluatedPermission` field holds `anthropic.BetaManagedAgentsAgentEvaluatedPermissionAsk`. The reply itself is the `OfUserToolConfirmation` variant, posted with `client.Beta.Sessions.Events.Send`.

```go
for stream.Next() {
    current := stream.Current()
    if current.EvaluatedPermission == anthropic.BetaManagedAgentsAgentEvaluatedPermissionAsk {
        // decide, then send OfUserToolConfirmation via client.Beta.Sessions.Events.Send
    }
    // handle the event and continue to the next one
}
```